**Q: If a commerce-builder skill describes something one way and the reference code does it another way, I should trust the code, yes?**

Yes. The README of commerce-builder, the Claude Code plugin in Anthropic's anthropics/commerce-agents repository, settles this directly: "Where this plugin's text and the reference code disagree, the code is right." The reference code is the code in the commerce-agents repository, and the rule applies to the text of the plugin's six skills and four commands. The commands read the reference repo while they run, from the current checkout, a local clone, or a fresh one.